**What does `compaction_summary` mean in a Claude API preserved-thinking diagnosis, and how do I fix it?**

It means your code replaced older turns in place with a shorter summary and left the tail intact. The kind is `blocks_replaced`, and `prefix_diff.py` shows `messages[i..j] replaced by 1 message(s)`. The tail's `thinking` blocks now follow a different history, so they fail the prefix check, which requires the preceding conversation to be unchanged.

You can give up the tail's thinking by stripping it as a recorded decision or by sending `drop_block` from the compaction onward, never in the middle of a tool round. You can switch to simple compaction, which replays nothing older than the summary. Or you can use on-demand compaction under the `compact-2026-09-04` beta, which keeps the retained thinking verifiable.